**We collect logs and traces for all our agents, but my understanding is that this alone won't tell us one has been compromised. Is that right?**

That's right. In Anthropic's guide "Zero Trust for AI agents," observability captures what agents do, and behavioral monitoring determines whether those actions are normal or suspicious. Logs and traces supply the data. Detecting compromise takes two further things: an understanding of the agent's baseline behavior, and the ability to identify deviations from it. The guide describes effective monitoring as a move from reactive investigation to proactive threat detection.